An empty thinking block, one with `"thinking": ""` and a signature, still goes back to the Claude Messages API on the next turn. Its signature is an encrypted copy of the full thinking that Claude can pick up later. To continue a conversation, add the whole response to `messages` with every thinking block unchanged, so that Claude keeps its earlier reasoning. When the next request returns tool results, sending the blocks is required.

```json
{
  "type": "thinking",
  "thinking": "",
  "signature": "EosnCkYICxIMMb3LzNrMu..."
}
```